Two data handling limits apply to Claude Managed Agents, which is in beta on the Claude API and Claude Platform on AWS. It lacks HIPAA eligibility across all of its sub-features, and it lacks zero data retention (ZDR) eligibility apart from self-hosted Managed Agents under Legacy ZDR. To check whether a request falls under these limits, look at its path. The applicable endpoints are these three:

```
/v1/agents
/v1/sessions
/v1/environments
```